**Objective first, data second**

Before writing a financial prompt for Claude, an analyst should decide what the analysis is meant to answer, and then limit the request to data that directly serves that aim. The reason is scale: an integration can return hundreds of metrics spanning many years, and pulling everything costs time, adds processing complexity and blurs the focus. Targeted requests give cleaner, more manageable output. This practice is the principle of requesting only relevant information.